An orchestra keeps Claude switched off in its musicians' Slack workspace, but the touring staff want it in #tour-planning. Worried that one exception cuts the channel loose from everything else, the developer plans to copy all the workspace's values into the channel.

The copy isn't needed. The Claude Tag API (beta, limited to Claude Enterprise organizations) resolves inheritance separately for each setting, so a channel that overrides one setting still inherits the others. An Update Slack Channel request can carry just this:

```json
{"settings": {"enabled": true}}
```

For `enabled`, the nearest level's value applies, and the channel is nearer than the workspace, so Claude is on in #tour-planning. The channel stores no `model`, so it goes on using the workspace's model. One setting is never inherited at all: `reply_mode` comes only from the channel's own value.